On a past-due account, a pair of charges is almost always one catch-up payment plus the current one, so the dates deserve a look before anyone calls it a duplicate. The support agent in Anthropic's agent-sdk-workshop customer-support breakout needs that guidance to answer ticket T-1050 correctly, and it gets there by following the system prompt line "Search the knowledge base." The search surfaces the article that holds the rule, `kb-duplicate-charges`.